PR Steward, Anthropic's agent for fixing GitHub pull requests (public beta on Claude's Team and Enterprise plans), doesn't work on every pull request. It skips drafts, pull requests from forks, and pull requests opened by someone who lacks write access to the repository. An Owner or a Claude Ship admin can change the repository's setting so that PR Steward includes drafts, or so that it normally starts only when someone asks it to.